**Q: When does extra thinking actually pay off for a Claude agent operating a computer?**

Anthropic lists four situations in its May 2026 article "Best practices for computer and browser use with Claude", written for the Claude 4.6 family (Opus 4.6, Sonnet 4.6, Haiku 4.5) and Claude Opus 4.7. Thinking helps most when the model needs to:

- plan a multi-step sequence before starting, as in "I need to open Settings, navigate to Privacy, then disable tracking";
- recover from an unexpected UI state, such as a dialog that wasn't anticipated;
- cross-reference what's on screen with the task instructions;
- complete challenging projects on professional software.

Anthropic contrasts these with most computer use actions, which it describes as perceptual and mechanical, like finding the right element and clicking it.